**Our logs show HTTP 529 responses from the Claude Messages API, and I'm writing a handler for them. Are there specific codes I can match on?**

Yes, two. The beta reference for `POST /v1/messages` pairs HTTP status 529 with `compaction_unavailable` and `resumption_token_check_unavailable`. Your handler finds either value in `error.details.error_code` in the response body.

For `resumption_token_check_unavailable`, the server cannot check the request's `resumption.token` for a temporary reason, and you send the same request again.

Leave room for a 529 handler to meet other errors, since any method can also return the general HTTP errors. On a streaming call, the status code is only useful for rejections before the stream starts; later errors arrive in the stream after a 200 status.